A financial adviser has clients asking whether a long-established fund company is abandoning its old way of studying investments now that it uses AI. He wants to hear how the company's own investment chief frames it.

Eric Veiel is President, Co-head of Global Investments, and Chief Investment Officer at T. Rowe Price. In the September 10, 2026 announcement of Claude's expansion across the firm's investment organization, he described Claude as an extension of a research process that has served the firm's clients for nearly 90 years. "Claude lets our investment professionals cover more ground and go deeper on what matters," he said. The adviser can pass this on as Veiel's characterization. T. Rowe Price is an active manager, so its decisions rest on its own fundamental research, and its stated goal with Claude is more capacity for that work.